When someone asks an employment question without naming a state, Anthropic's employment-legal plugin (claude-for-legal repository) uses the state with the most employees as the default jurisdiction. That headcount question is one of four that the plugin's cold-start interview puts to users who have not supplied a jurisdiction table or similar document. The other three cover each US state where even one employee works, all countries outside the US with employees, and whether the company operates remote-first or from offices.